**Claude-powered apps: what they are and who pays**

In an article dated July 25, 2025, titled "Build and share AI-powered apps with Claude," Anthropic introduced the ability to build, host, and share interactive AI-powered apps directly in the Claude app. The stated aim concerned growth: developers would be able to iterate faster on their AI apps without worrying about the complexity and cost of scaling for a growing audience.

The mechanism is the artifact, a piece of work that Claude creates for a user in the Claude app. With this release, Claude can create artifacts that interact with Claude through an API. An artifact that makes such calls becomes an AI-powered app. Anthropic describes these as apps "where the economics actually work for sharing."

Two arrangements stand behind that phrase. The first covers access. A person who uses a Claude-powered app authenticates with the Claude account they already have, and neither that person nor the app's creator needs to manage API keys. The second covers cost. The API usage that a person generates in the app counts against that person's own subscription, not the creator's, and the creator pays nothing for it.

Taken together, these rules mean that each additional user brings their own login and their own subscription, which is how the design relates to Anthropic's stated goal of removing the cost of scaling as an audience grows.